Priya keeps the books for two clients, a bakery on QuickBooks and a design studio on Xero. Before closing the month for each, she wants to know what Claude can read from the two systems and where the details are written down.

In the month-end-prep skill of Anthropic's Small Business plugin, the two ledgers are peers but supply different data. QuickBooks provides the P&L (profit and loss) and the transaction list, and its mapping is in the skill's file `quickbooks-reconcile.md`. Xero provides the P&L, bills, invoices and the bank-transaction queue, and its mapping is in `xero-reconcile.md`.

For the bakery, Priya can therefore expect a close built on the P&L and the transaction list. For the studio, the close draws on the P&L together with bills, invoices and queued bank transactions. Both follow the same close sequence and end in the same packet format.